The m5-onboard skill belongs to the cwc-makers plugin in the anthropics/claude-plugins-official repository on GitHub. It automates end-to-end onboarding of an M5Stack ESP32 device that has just been plugged in, covering the Cardputer, Cardputer-Adv, Core, CoreS3 and Stick. Its workflow detects the device on USB, identifies the model, flashes UIFlow 2.0 firmware and then pushes a MicroPython app bundle onto `/flash/`. Once that bundle is in place, the device boots into user software.